A startup sells a slide-generation product to businesses and rebills Claude usage through a homegrown metering spreadsheet. Some customers already have a Claude organization and would rather pay there. The startup also holds Priority Tier capacity and wants its live-presentation requests to draw on it.

Linked billing, a Messages API feature, fits the first need. It lets a developer's customers pay for the Claude usage in the developer's product through their own Claude organization, which takes that usage out of the spreadsheet.

Service tiers on Claude Platform fit the second. The feature lets a request use the organization's Priority Tier capacity. Linked billing concerns who pays for usage, and service tiers concern which capacity a request uses.